The Shadcn UI plugin, a Model Context Protocol (MCP) server in the Claude marketplace, provides AI assistants with four kinds of material about shadcn/ui components. According to its listing, these are component source code, demos, blocks, and metadata. An assistant using the server can therefore reach the code of a component as well as the demos, blocks and metadata that the server exposes.